Name and hosts are the details to match on when a credential seems to have vanished from a Bundle in the beta Claude Tag API, available to Claude Enterprise organizations only. Getting `404` for it is no proof of deletion. Fetch the list of credentials for that Bundle and search for an entry whose name and hosts are the same as before. If one is there, its secret may have been replaced by someone in claude.ai, an action that gives the credential another ID.